Marcus leads a support team and has installed Anthropic's customer-support plugin, from the repository anthropics/knowledge-work-plugins. His agents keep asking at what moment they should reach for the tool that sorts tickets, as opposed to the ones that research questions or write replies.

The plugin's ticket-triage skill states its own occasion: a new ticket has come in and a first decision is still open. Four needs qualify. The ticket needs a category. It needs a priority on the scale from P1 to P4. Someone must decide which team should handle it. Or it should be checked, before routing, to see whether it is a duplicate or a known issue.

Marcus can therefore tell his agents to use ticket-triage on arrival of a ticket, when any one of those four questions is unanswered and the ticket has yet to be sent to a team.